The sales team's small Zoom integration starts getting throttled one afternoon, though its traffic has not changed. Its maintainer later learns that another department launched a heavy export job from a separate app in the same company account.

The two can be connected, because Zoom REST API rate limits are per account, not per app. The `build-zoom-rest-api-app` skill in the Zoom plugin (anthropics/knowledge-work-plugins) warns that all apps on the same Zoom account share the limits, so one heavy app can impact the others. Registering a second app on that account does not provide a separate allowance.

The skill's advice is to monitor the `X-RateLimit-Remaining` headers proactively. For 429 Too Many Requests errors, it directs readers to its guide `concepts/rate-limiting-strategy.md`, which covers limits by plan, retry patterns and request queuing.